Continuity in the Claude API memory tool depends on two conditions. The later conversation sends the same `tools` entry, and the application's handler, which runs Claude's file operations, serves the same store. When both hold, a Claude 4 or later model continues from the same memory. In Python the repeated argument to `client.messages.create` is:

```python
tools=[{"type": "memory_20250818", "name": "memory"}]
```

The store has to match because memory lives entirely in the application.